Plain questions work fine in a structural engineering assistant, but one customer's requests fail with a 400 whenever Claude is given the ability to run code for load calculations. The failures began the day that customer started paying for its usage from its own Claude organization.

That arrangement is Linked billing, a beta feature of Claude Platform OAuth. The Messages API (`/v1/messages`) can bill a linked customer, with one exception: a request that bills a customer can't use billable code execution features. The Claude API refuses any request that combines the two, and the refusal is a 400.

The fix is to send the code-running requests as ones your own organization pays for and keep billing the customer for the rest. Paying for a request yourself isn't an option for an organization that Anthropic has limited to billing customers.